The "User and Meeting Creation Chain" guide in the Zoom plugin of anthropics/knowledge-work-plugins lists prerequisites for creating a Zoom user and then a meeting for them. It calls for a Zoom app that uses Server-to-Server OAuth, which the guide recommends, or OAuth. The app needs two scopes, `user:write:admin` and `meeting:write:admin`. Admin privileges on the Zoom account are required as well.